An engineering lead named Tomás reviews every tool his team adds to its editors and terminals. A developer asks to install something that teaches Claude Code about Netlify, and Tomás wants to know what exactly is inside the package and how large it is.

The package is the Netlify Skills plugin for Claude Code. According to its listing on the Claude plugin marketplace, it bundles 12 skill references, which the listing calls "factual, up-to-date" and says cover "the full Netlify ecosystem." Each skill is a reference that Claude draws on for one part of the platform, such as serverless functions, forms or caching. For his review, Tomás can record the count as 12 and note that the descriptions of accuracy, currency and coverage are the listing's own claims.